**Q: I added the redirect URI under Web in our Entra app, but Claude Desktop's local Microsoft 365 connector still fails with `AADSTS50011`. Isn't it registered already?**

It's registered in the wrong place. `AADSTS50011` is a redirect mismatch, and for the local Microsoft 365 connector in Claude Desktop on 3P, putting the URI under *Web* is one of its three causes. The others are a URI that is missing from the local-mode app registration and a URI entered with a different value.

Read the URI named in the error message. It is `http://localhost` for browser sign-in, or the platform's broker redirect URI for sign-in through the OS identity broker. Add or correct that URI under *Mobile and desktop applications*.